Two-step removal applies to Sealed Safety Data that Enterprise Frontier Safeguards (EFS, in beta) keeps in a Google Cloud Storage bucket. Sealed Safety Data is the encrypted form of prompts, responses, and model reasoning used for automated safety monitoring. In the first step, the bucket's lifecycle rules delete an object after it's 28 days old. In the second, those rules permanently remove it, at least a day after the deletion.